Priya administers Claude for an engineering firm on a Claude Enterprise plan. Each month the finance lead asks which employees consume the most tokens, and she has been guessing from team sizes.

The Claude API's Get Per-User Token Usage endpoint answers that question. It is called with `GET https://api.anthropic.com/v1/organizations/analytics/user_usage_report` and returns token usage per user across a date range, ranked by a chosen token metric. It needs an API key with the `read:analytics` scope. Usage with no user account, such as Code Review usage and Claude Tag usage in Slack channels, is left out.

The endpoint is one of the legacy Claude Enterprise usage and cost reports. Because Priya is building something new, she should use `GET /v1/organizations/analytics/usage` in the Usage and Cost Analytics API instead. The legacy path matters mainly to people who maintain an existing integration.